`"type": "inline"` under an issuer's `jwks` lets a Kubernetes cluster with a private issuer URL federate with the Claude API through Workload Identity Federation (WIF). The cluster's keys are supplied in the registration. Anthropic never tries to reach `issuer_url` in this mode; it compares the value with the `iss` claim of the JWT.

```json
{
  "name": "onprem-k8s",
  "issuer_url": "https://kubernetes.default.svc.cluster.local",
  "jwks": {
    "type": "inline",
    "keys": [{ "kty": "RSA", "kid": "...", "n": "...", "e": "AQAB" }]
  }
}
```

You must update these keys when the cluster rotates its signing key.